**Cropping, recoloring or illustrating on request**

An online shop might hope to upload a product shot and receive it back with the sofa recolored green, or to describe a banner and get artwork in return. Neither request can be fulfilled by Claude Sonnet 5.6 or any other Claude model, since recoloring is editing and the banner is generation. What the shop can get is an analysis of the existing shot. The reason is that Claude vision is strictly image understanding: it interprets pictures and never creates, edits or manipulates them.